**One of my turns appends about 40 text and image blocks. The breakpoint is on the final one. Is that enough to reuse last turn's cache?**

No, that turn outruns the lookback window. On the Claude API, each `cache_control` breakpoint walks backward at most 20 positions looking for an earlier cache entry. With roughly 40 new blocks in between, the previous entry is out of reach. The request misses silently, with no error to tell you.

You have two fixes. Add an intermediate breakpoint every ~15 positions in long turns, or put the marker on a block within 20 positions of the previous turn's last cached block. The marker itself looks the same wherever it goes:

```json
"cache_control": {"type": "ephemeral"}
```